**Four prompting techniques in templates from Anthropic's prompt generator**

When Anthropic introduced its Console prompt generator in May 2024, it explained that the generated templates draw on many of its prompt engineering best practices. Four of them appear in the published description.

*Role setting* encourages Claude to take on the characteristics of an expert at the chosen task. Anthropic's content moderation template does it in one sentence:

```
You will be acting as a content moderator to classify chat transcripts as either approved or rejected based on a provided content moderation policy.
```

*Chain-of-thought reasoning* gives Claude time and space to collect its thoughts before answering, which Anthropic says allows more thorough and well-reasoned responses to complex queries. A template for recommending products from a customer's previous transactions implements it this way:

```
In a <scratchpad>, brainstorm 3 different product recommendations you could make to this customer based on their transaction history. For each potential recommendation, provide a brief rationale explaining why you think it would be a good fit for this customer.
```

*XML tags around variables* keep the parts of a prompt clearly delineated. Variables are input fields where custom data can be inserted, and the templates often place them between tags. A template for translating code to Python wraps the longer, more ambiguous `{{CODE}}` variable in `<code>` tags and leaves the simple `{{LANGUAGE}}` variable inline:

```
Here is the code to translate:

<code>
{{CODE}}
</code>

The code is written in {{LANGUAGE}}.
```

*Example inputs and outputs* appear in some templates. Claude writes them to give itself clear direction about the types of answers it thinks the user wants, and the user can edit them to match the desired output formatting.